**Q: Trade study in Claude for Manufacturing, matrix half empty. Does it fill the gaps? And what happens to an option that misses a must-have requirement?**

It does not fill them. The `trade-study-report` skill in the Claude for Manufacturing plugin takes a filled-in matrix and whatever analysis exists, and turns them into a ranked, cited comparison of the design options. The plugin's README says it never invents a score for a cell nobody filled in.

Hard requirements are handled separately from scoring. An option that fails one is disqualified outright instead of being marked down. Requests such as "compare these options," "write the trade study" or "score these against the requirements" bring the skill in.